**Key takeaway of the writing lesson in AI Fluency for Scientists (beta)**

The lesson "Write with AI, and stay accountable for what you send," part of AI Fluency for Scientists (beta) on Claude Academy, has one key takeaway: stay involved at every stage, first the structure, then each piece, then the whole thing. In its exercise, the learner chooses a reader and starts a one-page memo with Claude. The work goes in stages: structure, thesis, and then one paragraph at a time.